Three companies served as Anthropic's examples of early builders when it brought a new model to Amazon's managed service for foundation models on August 23, 2023. They were the information and analytics provider LexisNexis Legal & Professional, the travel information company Lonely Planet, and the workplace solutions firm Ricoh USA. The service was Amazon Bedrock, and the model that Anthropic announced that day as available to Bedrock customers was Claude 2.